**Q: One short clip, need the transcript back right away. Which Zoom Scribe endpoint?**

That is fast mode in Zoom AI Services Scribe, and the endpoint is:

```text
POST /aiservices/scribe/transcribe
```

The Scribe Transcription Pipeline use case in the partner-built Zoom plugin for Claude (GitHub repository anthropics/knowledge-work-plugins) describes fast mode as the variant for one short file when an immediate response is needed, which matches your case on both counts. If the recording were long, or if you had many files, the plugin would direct you to batch mode instead, which uses a different endpoint, `POST /aiservices/scribe/jobs`.